**Showing mod command output to the user but not to Claude**

Normally the text that a Claude Code mod's command returns lands in the transcript and Claude reads it. To print the text for the user only, register the command without `immediate`, write a `command.run` hook that never calls `next`, and return the flag `isTextDisplayOnly: true` with the text. Versions of Claude Code before v2.1.326 can still let Claude read the output, and so can a hook that calls `next` or a registration that includes `immediate`. In JavaScript:

```javascript
on('command.run', { command: 'standup' }, async ($, e) => {
  return { text: 'Summary: ...', isTextDisplayOnly: true }
})
```